**`${VAR}` expansion in MCP policy entries**

`${VAR}` and `${VAR:-default}` references are expanded before Claude Code matches a `serverCommand` or `serverUrl` entry in `allowedMcpServers` or `deniedMcpServers`. Expansion happens on both sides: in the policy entry and in the server's configured value. The entry below matches a `.mcp.json` server whose command uses the same `${HOME}` reference or the expanded path.

```json
{ "serverCommand": ["${HOME}/bin/server"] }
```

On Windows, reference a variable that is set there, such as `${USERPROFILE}` in place of `${HOME}`.